**Why users are told to trust a plugin's developer first**

Which tools a plugin developer makes available is outside Anthropic's control. Anthropic is also unable to verify that those tools will work as intended, or that they will stay unchanged. For these reasons, users are advised to use plugins only from developers they trust. This caution appears on the Claude marketplace listing for Aiera, the plugin for Aiera's financial data APIs.